**Before and after: everyday interface changes in Claude Code 2.1.118–2.1.120**

| Area | Earlier | After the change | Version |
|---|---|---|---|
| Usage commands | `/cost` and `/stats` were separate commands | Both are merged into `/usage` | 2.1.118 |
| Vim editing | No visual modes | Visual mode (`v`) and visual-line mode (`V`) | 2.1.118 |
| Footer PR badge | Pointed at github.com | `prUrlTemplate` can point it at a custom code-review URL | 2.1.119 |
| `/usage` in VS Code | Returned plain-text session cost | Opens the native Account & Usage dialog | 2.1.120 |

The merge into `/usage` did not remove the old names. Typing `/cost` or `/stats` still works, as a shortcut that opens the relevant tab. The two vim modes came with selection, operators and visual feedback.

Version 2.1.119 added an environment variable along with the badge setting: `CLAUDE_CODE_HIDE_CWD` hides the working directory in the startup logo.

One file, `~/.claude/settings.json`, figures in two of these releases. In 2.1.119, settings chosen through `/config`, among them theme, editor mode and verbose, began to persist to that file and to participate in project/local/policy override precedence. In 2.1.120, voice dictation in the VS Code extension began respecting the `language` setting stored in the same file.